**Plug and Auto-fill compared**

Every row of the dashboard produced by tres-recon-gaps, the reconciliation gap skill of the TRES Finance plugin for Claude Code, has two buttons in its Actions column. Each copies a ready-to-paste prompt, but they ask Claude for different things.

| | ↳ Plug | ⟳ Auto-fill |
|---|---|---|
| Outline | blue | purple |
| Request | a one-time plug | a gap-fill rule |
| Identifies wallet, short address, asset, platform | yes | yes |
| States direction and amount | yes | no |
| States an interval | no | daily |

The Plug prompt:

```
Please plug the reconciliation gap for wallet "<name>" (<short-address>), asset <symbol> on <platform>. Direction: <INFLOW/OUTFLOW>, amount: <amount> (<$fiat>).
```

The Auto-fill prompt:

```
Please create an auto gap-fill rule for wallet "<name>" (<short-address>), asset <symbol> on <platform>, with a daily interval.
```

Both are one-liners and both are self-contained. Neither button changes any data by itself, because the HTML file sends no HTTP requests and serves purely as a display. Claude carries out the change once the user pastes the prompt into the chat, and since Claude's MCP session is already authenticated, no credentials have to be present in the browser.

The direction named in the Plug prompt matches the dashboard's semantic accent colors, in which each color has a fixed meaning. INFLOW, or a positive gap, is blue `#4f8ef7`, and OUTFLOW, or a negative gap, is red `#f7614f`. Auto-fill actions take purple `#9d7fea`. The palette is completed by amber `#f5a623` for pending warnings and green `#3ecf8e` for success toasts.